**Offering a Claude connector or plugin to other people**

If you've built a connector or plugin that you want others to install in Claude, a paid Claude plan is what qualifies you to send it in for review, with no prior application to a partner program. Members of a Team or Enterprise organization need an Owner to make the submission. The place it gets submitted to is Anthropic's directory.